An operations engineer at a publishing house is asked to provision a key for a dashboard that shows the remote MCP servers the company has added to Claude Enterprise. She needs to know which kind of key will be let in.

The dashboard calls the Get Connector endpoint of the Claude API, `GET /v1/organizations/connectors/{connector_id}`, which accepts two kinds of credential. An Admin API key works with either the `read:connectors` scope or the `read:org_audit` scope. A Compliance Access Key works with the `read:compliance_org_data` scope, but that scope is accepted only while the Compliance API is enabled.

Her company does not have the Compliance API enabled, so she chooses an Admin API key with `read:connectors`. Each call also sends `anthropic-beta: ce-connectors-2026-09-16`. The Connectors API is in beta for Claude Enterprise organizations only, not for Claude Platform (Claude Console) organizations or those with HIPAA readiness enabled.